A judge's reasoning, runtime numbers and the conversation itself can all be stored with one repetition in a hillclimb `state.json` (claude-api skill, schema v2). Reasoning is text filed under the id of the metric it concerns, in `explanation`. Runtime values are numbers filed under perf field ids, in `perf`. The conversation is a `Turn[]`, in `transcript`. All three are optional on `RepResult`.

```json
{
  "scores": { "tone": 9 },
  "explanation": { "tone": "Polite and direct." },
  "perf": { "out_tokens": 212, "tool_calls": 0 },
  "transcript": [{ "role": "user", "content": "Draft a reply." }]
}
```